**Finding out which API key a TypeScript Agent SDK session is using**

A session's key can come from the `ANTHROPIC_API_KEY` environment variable, from an `apiKeyHelper` command, or from the key Claude Code saved during a login with a Claude Console account. Claude Code labels those origins `ANTHROPIC_API_KEY`, `apiKeyHelper` and `/login managed key`, and it reports `none` when the session has no API key at all. To read the label, look at the init message (`SDKSystemMessage`) that the TypeScript Agent SDK delivers. The field there is `apiKeySource`, and its type is `ApiKeySource`.